**Decision guide: which sources checklist applies to an investigation?**

In Anthropic's claude-for-legal GitHub repository, the employment-legal plugin's internal-investigation skill chooses a sources checklist, a list of evidence to collect, by investigation type. Four templates exist:

- Harassment, discrimination or retaliation: the HR template, 11 items.
- Expense fraud, procurement irregularities or embezzlement: the financial misconduct template, 11 items.
- Conflicts of interest, undisclosed relationships or governance failures: the executive misconduct template, 11 items.
- Retaliation for protected activity: the whistleblower template, 10 items.

Whichever applies, each entry has four fields and starts as `open`:

```yaml
  - id: 1
    source: "Expense reports — subject, relevant period"
    status: open
    notes: ""
```

Consider a tip about irregular vendor payments, which could lead to either of two templates depending on the question under investigation.

**If the question is whether money was mishandled,** the financial misconduct template applies. It follows the transactions through the subject's expense reports, approval records, vendor and contractor contracts, invoices and payments, and AP (accounts payable) and GL (general ledger) entries. It also lists system access audit logs and earlier audits or reviews covering the period. Email/messaging review reaches the subject, approvers and counterparties. The subject and approvers are interviewed, as are counterparties or vendors if they are accessible.

**If the question is whether the person who reported it suffered retaliation,** the whistleblower template applies. It calls for interviewing the complainant, obtaining the original complaint or tip (written, if such a form exists), and gathering records on the underlying allegation. It then turns to records of adverse action against the complainant after the protected activity, interviews of decision-makers and the respondent, and the decision-makers' email and messages in the relevant timeframe.